Ben Vincent, the CTO of the media agency Brainlabs, uses Claude Cowork as his own ideation tool. Cowork is the Claude product that Brainlabs rolled out to about 1,000 employees, who hand it recurring tasks and pick up finished work. Vincent described his personal use this way: "I have a bunch of random ideas that I never have the time to explore." By his account, he now writes such an idea down in Cowork, Claude investigates it and builds him a document, and he ends up with the information he needs.